**We grade many Claude Managed Agents sessions against the same rubric. Do I really have to paste the whole markdown string into every outcome? Using the Python SDK.**

Pasting isn't necessary. Upload the rubric (the markdown criteria that an outcome is graded against) through the Files API, then refer to it by ID in each session's `user.define_outcome` event. Outcomes are part of the Claude Managed Agents beta, header `managed-agents-2026-04-01`. Below, `session` is an existing session:

```python
from pathlib import Path
from anthropic import Anthropic

client = Anthropic()
rubric = client.files.upload(file=Path("/tmp/rubric.md"))

client.beta.sessions.events.send(
    session_id=session.id,
    events=[
        {
            "type": "user.define_outcome",
            "description": "Build a DCF model for Costco in .xlsx",
            "rubric": {"type": "file", "file_id": rubric.id},
        }
    ],
)
```

The upload call is `client.files.upload`, and `rubric.id` goes in `file_id` with the rubric `type` set to `"file"`.